AirOps is a software startup based in North America. It works with marketing teams, including those at Ramp, Kayak, Chime, Carta and Rippling, to show them how their brand appears in AI search and to create content that wins more visibility there. Anthropic's case study on the company describes Claude as powering both sides of the AirOps platform: Claude generates long-form content that has to meet a rigorous quality bar, and Claude also evaluates that content before it ships.